The moment a member finished a Claude Academy course is nested rather than top level in the enrollment that the Admin API returns to a Claude Enterprise organization (HIPAA readiness not enabled). Look inside `status`:

```json
"status": {
  "type": "completed",
  "completed_at": "2026-10-08T18:04:00Z"
}
```

The other timestamps sit directly on the enrollment as `created_at`, `updated_at` and `badge_issued_at`. For which course it was, a readable name such as "Claude Code 101" is in `course_title`, and an identifier such as `acco_tk9do23ky8ac` is in `course_id`.